"Why can't they check each request as it arrives and then throw it away?" a backend developer asks in a planning meeting, after learning that Anthropic keeps prompts for certain models.

He is asking about Anthropic's retention policy for covered models (Mythos-class models and similarly capable future models that Anthropic designates), which keeps prompts and outputs for 30 days, effective June 9, 2026. The reason is that some attacks only become visible across multiple requests. Best-of-N jailbreaking, for example, sends hundreds of slight variations of a prompt in the hope that one will work. Larger patterns of misuse, such as state-sponsored espionage or data extortion campaigns, surface only when Anthropic's safeguards classifiers can look across many requests. Detecting these threats requires holding prompts and outputs temporarily so that they can be analyzed together instead of one at a time.